**Q: Our dashboard counts how many chats the Claude support bot escalates. Low number means it's doing well, correct?**

A raw count can't tell you that, because it hides the conversations that needed a person and never got one. The metric to use is escalation efficiency, which measures Claude's ability to recognize when a query needs human intervention and to escalate it appropriately.

Track the percentage of correctly escalated conversations versus those that should have been escalated but weren't. Aim for an escalation accuracy of 95 percent or higher. If what you want to know is how many inquiries the chatbot handles successfully with no human involved, that is a separate business metric, deflection rate, whose typical target is 70–80 percent depending on the complexity of inquiries.